Two services at an antiques auction house share one helper that picks up Claude's interrupted web research by resending the conversation. The provenance service works. The valuation service, which opted into a beta for long turns, gets HTTP 400 from the same helper.

That beta is Resumable Messages, which lets one turn in the Claude Messages API span several requests. It changes how `pause_turn` is handled. That stop reason appears when the server-side loop running server tools, such as web search, reaches its iteration limit (10 by default).

Without the beta, you continue by appending the paused `content` as an `assistant` message and sending the request again. With it enabled, you continue with the response's resumption token, and a continuation request that enables Resumable Messages but carries no token can return a 400 error. The shared helper needs two paths, with the valuation service supplying the token.